A support-tools developer exposed every endpoint of her API to agents, and now turning a customer conversation into a bug ticket takes a long chain of calls. Anthropic's advice for Model Context Protocol (MCP) servers, the servers that expose a system's tools to agents, is to group tools around intent instead of wrapping an API one-to-one. In its April 22, 2026 article, Anthropic says fewer, well-described tools consistently outperform exhaustive API mirrors, and grouping lets an agent accomplish a task in a couple of calls instead of stitching many primitives together. Its example matches her case: a single `create_issue_from_thread` tool beats `get_thread` + `parse_messages` + `create_issue` + `link_attachment`. She would design one tool for the whole job the agent intends to do and describe it well.